A gym-membership platform offers a settings screen with two checkboxes for where a billing key may be inserted. Unticking both produces a 400, and so does the "reset" button, which blanks the value.

Both errors come from validation in the Claude Managed Agents vault API. An `environment_variable` credential must keep at least one `injection_location` enabled, meaning its secret can be substituted into the header, the body or both. A create or update that would disable both is rejected. An explicit `null` is rejected too, whether on the object or on a field. Each of these returns 400:

```json
{ "injection_location": { "header": false, "body": false } }
```

```json
{ "injection_location": null }
```

```json
{ "injection_location": { "header": null } }
```

The screen should require one ticked box, and the reset button should omit the field and never send `null`.